`computer_toolset_20260801` and `browser_toolset_20260801`, Claude's computer use and browser use toolsets, have published overheads that are approximate: about 4,500 and about 6,600 input tokens with default members. The `usage` object in the response reports the exact token count for a given request. Before sending, the token counting endpoint provides an estimate of that count.